Large migrations, long-horizon coding and multi-step agents that work across enterprise tools and data are the jobs Anthropic assigns to Claude Opus 5.5, which it calls a daily driver for agentic coding and enterprise work. On the Claude Platform this model is billed at $20 per million output tokens and $4 per million input tokens. Cache writes are $5 per million tokens and cache reads are $0.20 per million tokens, with both figures applying to prompt caching with a 5-minute time to live.